Players of a text adventure should see each room description appear gradually, and the game's save file needs the complete response afterward. The developer would prefer not to assemble that response by hand.

The `client.messages.stream(...)` helper in the Anthropic Python SDK supplies both. It is entered as a context manager, here on the async client:

```python
import asyncio
from anthropic import AsyncAnthropic

client = AsyncAnthropic()


async def main() -> None:
    async with client.messages.stream(
        max_tokens=1024,
        messages=[{"role": "user", "content": "Describe a flooded crypt."}],
        model="claude-opus-5-6",
    ) as stream:
        async for text in stream.text_stream:
            print(text, end="", flush=True)
        print()

        message = await stream.get_final_message()
        print(message.to_json())


asyncio.run(main())
```

`stream.text_stream` yields the text for the player's screen. Still inside the block, `await stream.get_final_message()` returns the final message, and `message.to_json()` turns it into JSON for the save file.